**Q: A coworker told me Anthropic's prompt improver got Claude to stay within a word limit every time in some test. True?**

True, for one test that Anthropic ran itself. Anthropic reported on October 14, 2024 that the prompt improver in the Anthropic Console brought word count adherence up to 100% on a summarization task. The setup used ten Wikipedia articles, and Claude was instructed to write summaries within a specific word count range. After the prompt had been run through the prompt improver, Claude's adherence to that instruction was 100%. Anthropic attributed the result to Claude without naming a model version, and the figure covers those ten articles.